**Four platforms in the EFS public beta**

The Claude Platform, Claude Platform on AWS, Amazon Bedrock and Claude on Google Cloud are the four places where eligible enterprise customers can join one of Anthropic's public betas, limited to their organization's internal use. Microsoft Foundry support was listed as coming soon when Anthropic made the announcement on November 23, 2026. Having HIPAA readiness turned on rules an organization out. The beta is for Enterprise Frontier Safeguards, known as EFS.